Anthropic Sandbox Runtime (srt) on Windows restricts the filesystem by writing access control entries (ACEs) directly onto the paths in its configuration. The entries are additive, explicit `(OI)(CI)` ACEs for the `srt-sandbox` SID (security identifier). Paths listed in `allowRead` or `allowWrite` receive ALLOW entries, and paths listed in `denyRead` or `denyWrite` receive DENY entries. The runtime removes these ACEs at `reset()`.